A materials buyer returns from leave and needs to know whether an offer is still good. The vendor gave a period of validity instead of an end date, and she also wants to check the smallest order it will take and the shipping terms.

The supplier bid record in the claude-for-manufacturing plugin's supplier-bid contract holds all three. The `validity_until` field is the date the supplier stated. When the supplier stated a period, it is converted to a date in code from `received_at`, the time the bid was received, and shown both ways, so she sees the vendor's period next to the computed date.

The minimum order quantity sits in `moq`, with its unit of measure in `moq_uom`, as stated. The `freight_basis` field holds the Incoterm or freight term as stated. Anything the vendor did not supply is null.